Nadia manages relationships with about forty resellers for a company that sells accounting software. Her weeks go to the same four chores: writing quarterly reviews, preparing for partner calls, checking how the whole group is doing, and clearing approval requests. She wants to know whether Claude has something built for that work.

EULER for Partner Managers, a plugin in the Claude marketplace, addresses those four jobs. Its listing describes skills for partner-relationship managers at customer-admin scope. The skills orchestrate the EULER MCP, meaning they work through EULER MCP tools, to generate a Quarterly Business Review, pre-meeting partner briefings, a whole-portfolio pulse, and approvals triage.

To get it, Nadia opens claude.com/marketplace/plugins/euler-for-partner-managers and uses the "Add to Claude" link. The scope matters for her decision, since the listing frames these skills for managers working as customer admins.